Two Opus models, two Sonnet models, and one Haiku model make up the smallest platform list for SDK-driven retries of refused Claude Messages API requests. They are Claude Opus 5.5 and Opus 5, Claude Sonnet 5.6 and Sonnet 5.5, and Claude Haiku 5.5. The platform is Microsoft Foundry (hosted on Azure), and the feature, offered in beta as SDK middleware, is client-side fallback.